Product manager Felix connected Linear to Claude Code as an MCP server so that Claude could use its tools. Linear's server sits behind OAuth, a sign-in completed in the browser. His first attempt failed, and he figures he has to delete the server and start over.

He can retry from inside the session. He opens the MCP panel:

```text
/mcp
```

There he selects the server and chooses `Authenticate` again. His browser should open to the service's sign-in page, where he approves the connection.

If no browser window opens automatically, Felix copies the URL that Claude Code shows in the terminal and opens it manually. Once the sign-in is approved, the server's status in Claude Code changes to connected.